**The Channel member edits setting in Claude Tag**

**Channel member edits** is a scope setting in Claude Tag, the Claude app in Slack. When it is **Block**, ordinary channel members can't change the channel's **How Claude participates** setting or set channel instructions from the Configure link. Otherwise they can do both. **Block** also stops the channel's default model from being set by asking Claude in a thread, a route that is normally open to Owners, channel managers, and members alike. Channel managers can still edit instructions in assigned channels under **Block**.